**Q: I'm new to this. Claude sends my MCP tool a `digest` with each file. What is it, and can I store it as the file's checksum?**

The `digest` is the SHA-256 of the file's bytes, encoded in base64url with no padding. In a file argument (a tool argument marked `x-mcp-file` under the experimental `io.modelcontextprotocol/files` extension), it looks like this:

```json
"digest": {
  "algorithm": "sha-256",
  "value": "uU0nuZNNPgilLlLX2n2r-sSE7-N6U4D6ZVe-_rYh2sU"
}
```

Rely on it only after you verify it against the bytes that you received. The same caution covers the whole argument: your server shouldn't assume that any field, including `name`, `mimeType`, or `size`, is correct. If you do verify the digest, you can add `digest` to the file object's `required` list.